**For a scheduled Safety Cases job, can I save the time each run started and send that on the next run?** *That's how my other sync jobs work.*

Save a value from the data instead. With the Safety Cases API (beta, part of the Compliance API), store the largest `updated_at` you have read so far and send it as `updated_at[gte]` on the following run. The first run has no stored value, so it leaves `updated_at[gte]` out.

Expect overlap between runs. The API returns some Safety Cases slightly older than the time you send, and it returns a Safety Case again when it closes or gets a Safety Notice from Anthropic. Key your stored copies on `id` and update the existing copy each time. Run the job regularly so that your team can respond promptly.